**Q: In my Makefile I prefix `ant` calls with `ANTHROPIC_API_KEY=""` to neutralize a leftover key. Auth still doesn't use my login. Why?**

An empty variable is still a set variable. In Anthropic's `ant` CLI, `ANTHROPIC_API_KEY=""` wins its slot in the credential order, and the request authenticates with an empty key instead of falling back to the profile saved by `ant auth login`. The variable has to be unset.

To remove both overriding variables for one command, change the prefix to:

```sh
env -u ANTHROPIC_API_KEY -u ANTHROPIC_AUTH_TOKEN ant models list
```

Include `ANTHROPIC_AUTH_TOKEN` as shown, since a stale export of that variable overrides your login profile in the same way. Running `ant auth status` with the same prefix shows which credential source wins.